**Making a Claude request actually time out in PHP**

To stop a slow Claude API request after a fixed number of seconds, a PHP developer configures the HTTP client that carries the request. Putting a `'timeout'` value directly in `requestOptions:` accomplishes nothing by itself, because the PHP SDK leaves that option unenforced. The working approach builds a Guzzle client with its own `'timeout'` setting, measured in seconds, and passes that object to `Anthropic\Client` as the `'transporter'` request option.

```php
$http = new GuzzleHttp\Client(['timeout' => 5.0]);

$client = new Anthropic\Client(requestOptions: [
    'transporter' => $http,
    'maxRetries' => 2,
]);
```